Somewhere between two rural stops, a mobile library van loses signal while its Go app asks the Claude API for reading recommendations. The app has a `switch` on HTTP status with a `default` case, yet nothing is logged and the screen stays blank. The `switch` never ran.

In the Claude API Go SDK, `*anthropic.Error` represents non-2xx responses from the API. A transport-level failure arrives as another error type, for example a `*url.Error` wrapping a `*net.OpError`, so `errors.As` returns false. The handler needs an `else`:

```go
var apierr *anthropic.Error
if errors.As(err, &apierr) {
    // API error: branch on apierr.StatusCode
} else {
    // transport-level error (*url.Error wrapping *net.OpError, etc.)
}
```

The "no connection" message for the librarian belongs in that second branch. Network failures count as retryable, so the app can try again there.